A progress board at an animation studio shows one row for each workflow run open in a storyboard agent's session. When the money allotted to the session is used up, the rows keep their spinners, because the board listens only for session-wide status.

Claude Managed Agents (beta, header `managed-agents-2026-04-01`) reports on the runs individually. When a session reaches its budget, the hard spend ceiling set at creation, every open workflow run that is not already idle gets a `workflow_run.status_idle` event. This is in addition to `session.status_idle` with `stop_reason` `budget_reached`. The board should stop a row's spinner on that event and not wait for one from a run that was idle beforehand.

After the budget is changed or removed, each run that the budget paused gets `workflow_run.status_running`. A run paused by an interrupt stays paused until a `user.message` asks the agent to continue its runs.